**Recovering automatically from invalid thinking**

An application that wants failures visible and conversations alive can treat "The block is bound to a different conversation" as a per-conversation trigger. On Claude API preserved-thinking models like `claude-sonnet-5-6`, record the error, mark only the affected conversation to discard invalid thinking from then on, save that mark because the API doesn't remember it, and retry a single time. Should an identical error return, the option never arrived. In API terms, all requests carry the `thinking-binding-controls-2026-08-01` beta header and `prefix_mismatch_behavior: "error"`, which guarantees a 400, and marked conversations use `"drop_block"`.